**Six wrong assumptions about Managed Agents workflow runs**

In Claude Managed Agents (beta), a workflow is a program an agent writes to run many agents, and a workflow run is one execution of it. Each assumption below leads to faulty client code.

1. *"A `session.error` means the run is over."* That event lands on the failing thread's stream when a dependency such as the model, an MCP server, credentials, or billing fails. The run ends with `program_error` if one of its threads fails as a result and the workflow lets that end the run. The event alone ends nothing.

2. *"A thread tells me which phase it belongs to."* No event or field holds that. Phase events are the way to follow progress, and `session_thread_id` separates threads, since several in one run can have the same `agent_name`.

3. *"Every phase ID is in the declared list."* A phase event's `workflow_run_phase_id` is an `id` in the `phases` of `workflow_run.created`, but the API gives no guarantee.

4. *"I stop a run by handling its threads one by one."* Each agent works in a server-created thread that you can list, read, and stream, and whose tool calls you can answer from the primary stream. Stopping the threads means asking the agent to stop the run.

5. *"Finished threads need cleanup."* The server archives each one by the run's end, sometimes sooner, and stops it first if it is running or waiting on your client. It stays listed as `terminated`.

6. *"Agents the workflow defines reuse the session agent's prompt."* These inline agents use the session agent's model, but their system prompt, name, and description come from the workflow. The server supplies a name when the workflow gave none.